A finance manager opens a plugin she created in claude.ai, planning to pass it to her accounts team, and finds no **Share** button at all. She is on her company's Enterprise plan and made the plugin herself, so neither the plan nor ownership is the problem.

One cause of a missing **Share** on your own Claude plugin is that plugins and skills are turned off for the organization. In that case only an Owner can resolve it. She should ask an Owner to turn plugins and skills on, and point them to the guide "Turn plugins and skills off for everyone". **Share** can also be missing for another reason on Team and Enterprise plans: the plugin hasn't passed the organization's security scan. If plugins and skills turn out to be on already, the scan is the next thing to check.